A deployed support chatbot takes messages from customers, and some of those users may probe for a vulnerability that yields inappropriate content. According to Anthropic, Claude is inherently resilient to misuse, to queries outside its scope and to producing inappropriate responses. A customer service deployment nevertheless gains from extra protection layered over that resilience. Validating input and applying harmlessness screens are two such methods, and the guardrail that they serve is called mitigating jailbreaks.